**Where do I get the phase names of a Managed Agents workflow run, and why is one cut off?**

*Logging dynamic workflow runs in Claude Managed Agents. I want labels for the run and its stages. The one long name I found ends mid-word. Bug?*

It's expected behavior. In Claude Managed Agents (beta), a dynamic workflow run is work carried out under a workflow the agent wrote, and it is divided into phases. The `workflow_run.created` event holds the name and description of the run and of each phase, so take your labels from there. That event shortens names to 64 characters, which explains the one that stops mid-word. Keep the limit in mind if you compare these names with another copy: a longer name will agree only on its first 64 characters.